**Bug's fixed. How do I move an affected Claude conversation back to strict `"error"` mode?**

Clean its history first. A saved Claude API conversation still holds the change that invalidated its earlier thinking, which is why you've been sending `prefix_mismatch_behavior: "drop_block"` on each request. The response's `input_transformations` array lists each block the API drops. Remove those blocks and keep the thinking produced since.

If nothing else has changed, the conversation then passes with this setting, sent along with the `thinking-binding-controls-2026-08-01` beta header:

```json
{
  "thinking": {
    "type": "adaptive",
    "block_binding": {
      "prefix_mismatch_behavior": "error"
    }
  }
}
```

This holds for models with preserved thinking, such as `claude-opus-5-6` and `claude-sonnet-5-6`.